**A malformed or unrecognized resumption token**

If the value in `resumption.token` is malformed, or if Anthropic never issued it, the Claude API beta Messages endpoint rejects the request with HTTP 400. The remedy is to take the token exactly as the paused response supplied it and send it with no modification. Callers can recognize this failure by its error code, `resumption_token_invalid`, whose details object is `BetaResumptionTokenInvalidErrorDetails`.